**Division of labor in the Tamberwick Home `returns` skill**

Anthropic's GitHub repository anthropics/single-agent-loop-kit includes a small, runnable support desk example for Tamberwick Home, a company that is entirely made up. The example starts as a router plus six subagents in `app/`, and `single_loop/` holds one end state, the same agent written as a single loop. The `returns` skill belongs to that single-loop version and lives at `examples/support-desk/single_loop/skills/returns/SKILL.md`. It is a file of instructions for the agent, and its header names it and says when to load it:

```
---
name: returns
description: Return policy and how to start a return. Load when a customer wants to return or send back an item, or asks whether they can.
---
```

The skill separates enforcing the policy from explaining it. Enforcement belongs to the `start_return` tool, which the agent uses to start a return. That tool checks the policy itself and refuses when an order does not qualify, so the agent has no separate eligibility step to run.

Explanation belongs to the agent. The skill writes out the fictional company's sample policy "so you can explain an outcome." It has three rules:

- Items can be returned within 30 days of delivery.
- Final sale items cannot be returned.
- An order that has not been delivered cannot be returned yet.

The skill allows no exceptions to these rules. A customer who asks for one should be told plainly that the agent can't grant it, along with which rule applies.